**Q: How can I tell whether HIPAA actually got enabled on our Claude Enterprise org? And once it is, are we fine using Claude Code with patient data?**

Look in the HIPAA Compliance section of organization settings. A checkmark there confirms that your organization has been configured to process protected health information (PHI) through Claude in accordance with HIPAA. No checkmark means HIPAA isn't enabled.

The checkmark doesn't settle your second question. Enabling HIPAA alone leaves Claude Code and Cowork outside your Business Associate Agreement (BAA). The Primary Owner must separately apply the HIPAA configuration to Claude Code (local mode) and Cowork (local mode). Before that, Claude Code is covered only with zero data retention enabled, which is limited to qualified accounts.